**What is `bill_to: "user_profile"` doing on calls that already use the customer's token?**

*Inherited a Linked billing service. Every request has it, along with two extra headers. Redundant?*

It is a guard for a process where `ANTHROPIC_API_KEY` might be set beside the customer's OAuth access token, since some clients send the key instead. In the Claude Platform OAuth beta, the guard has three parts, sent on each request:

- the `anthropic-user-profile-id` header
- `billing_policy` with `bill_to: "user_profile"`
- the `user-profiles-billing-2026-10-01` beta header

If a guarded request goes out with the key, it either fails or bills the customer that the profile header names. Without `bill_to`, Anthropic would bill that request to you. Keep all three parts for as long as a key can reach the process.